# Quantization of Voyage AI embeddings

An embedding is a list of numbers representing a piece of text, and a large search index stores many such lists. Quantization shrinks them by converting high-precision values, such as 32-bit single-precision floats, into lower-precision formats. Moving to 8-bit integers cuts storage, memory, and costs by 4x, and moving to 1-bit binary values cuts them by 32x.

Voyage AI by MongoDB, an embeddings provider that can be used alongside Claude, exposes quantization on supported models through the `output_dtype` parameter. It takes five values: `float`, `int8`, `uint8`, `binary`, and `ubinary`.

The default is `float`. Each embedding comes back as a list of 32-bit (4-byte) single-precision floating-point numbers, the format with the highest precision and retrieval accuracy.

With `int8` or `uint8`, every value occupies one byte. The signed form, `int8`, spans -128 to 127, while the unsigned form, `uint8`, spans 0 to 255.

The `binary` and `ubinary` settings reduce each dimension to a single bit. The response is still a list of 8-bit integers, but each integer now carries eight packed bits: `binary` uses `int8` integers and `ubinary` uses `uint8` integers. As a result, the list is 1/8 as long as the embedding's actual dimension.

For a 1024-dimensional embedding, the formats compare as follows:

| `output_dtype` | List length | Element | Bytes of vector data |
| --- | --- | --- | --- |
| `float` | 1024 | 32-bit float | 4096 |
| `int8` | 1024 | integer, -128 to 127 | 1024 |
| `uint8` | 1024 | integer, 0 to 255 | 1024 |
| `binary` | 128 | `int8`, eight bits packed | 128 |
| `ubinary` | 128 | `uint8`, eight bits packed | 128 |

Before selecting a non-default type, check in the Atlas Embedding and Reranking API reference that your model supports it.